**How is-this-a-problem handles uncertainty**

`is-this-a-problem` is a speed-oriented skill in the product-legal plugin of Anthropic's claude-for-legal repository, meant to return a fine, needs a look or hold call within a minute. It makes an exception for doubt. When the answer is not clear, the skill tells Claude to say "I'm not sure, let me look properly." Its stated reasoning is that a wrong fast answer is worse than a slow right one.